**Which Methods Each Resource Accepts: Five Zoom Meetings API Resources**

Several small resources in the Zoom Meetings API look alike but accept different HTTP methods. The matrix below is drawn from the endpoint inventory in the Zoom plugin for Claude (`anthropics/knowledge-work-plugins`). Each cell holds an operation ID, the operation's name, and a dash means that no such operation is listed.

| Path | GET | POST | PATCH | DELETE |
|---|---|---|---|---|
| `/tracking_fields` | `trackingfieldList` | `trackingfieldCreate` | – | – |
| `/tracking_fields/{fieldId}` | `trackingfieldGet` | – | `trackingfieldUpdate` | `trackingfieldDelete` |
| `/users/{userId}/tsp` | `userTSPs` | `userTSPCreate` | – | – |
| `/users/{userId}/tsp/{tspId}` | `userTSP` | – | `userTSPUpdate` | `userTSPDelete` |
| `/sip_phones/phones` | `ListSIPPhonePhones` | `EnableSIPPhonePhones` | – | – |
| `/sip_phones/phones/{phoneId}` | – | – | `UpdateSIPPhonePhones` | `deleteSIPPhonePhones` |
| `/users/{userId}/meeting_templates` | `listMeetingTemplates` | `meetingTemplateCreate` | – | – |
| `/meetings/{meetingId}/survey` | `meetingSurveyGet` | – | `meetingSurveyUpdate` | `meetingSurveyDelete` |

Tracking fields and a user's TSP accounts follow the fullest pattern. The collection path lists and creates (or adds) items, and the item path gets, updates and deletes one. That makes five operations for the Tracking Field tag.

SIP phones have four operations. The `POST` is described as enabling a SIP phone, and the path for a single phone offers update and delete but no `GET`.

Templates have only two operations: listing meeting templates, and creating a template from an existing meeting.

A meeting survey is managed entirely through one path, which retrieves, updates and removes it. No `POST` is listed for it.